The cold-start-interview skill belongs to the commercial-legal plugin in Anthropic's claude-for-legal GitHub repository. After interviewing the user about how the contracts team works, it writes a document titled "Commercial Contracts Practice Profile" to this path:

```
~/.claude/plugins/config/claude-for-legal/commercial-legal/CLAUDE.md
```

The opening note of the profile tells the user to edit the file directly. Its stated reason is that every skill in the plugin reads the file before doing anything, so a correction made there applies everywhere.